The solution for implicit requests in Claude ticket routing has two parts. First, put real customer examples of indirect requests in the prompt, each with its underlying intent. Second, for particularly nuanced intents, state in the prompt what sets each one apart, so that Claude can apply the same distinction to other tickets. A sample case is "I've been waiting for my package for over two weeks now," which might be an indirect request for order status.